**How an MCP client signals that it supports IdP-controlled access**

When a Model Context Protocol (MCP) client supports access that a company's identity provider (IdP) grants or denies, it must say so in the capabilities that travel with its requests. Those capabilities sit in the `_meta` object of `params`, under the key `io.modelcontextprotocol/clientCapabilities`. The `extensions` object there receives one entry, set to `{}`:

```jsonc
"params": {
  "_meta": {
    "io.modelcontextprotocol/clientCapabilities": {
      "extensions": {
        "io.modelcontextprotocol/enterprise-managed-authorization": {}
      }
    }
  }
}
```

That entry is the required declaration for the Enterprise-Managed Authorization extension.